Two copies of the nightly puzzle-drafting deployment now exist in a crossword app's workspace. The previous CI run had created one, but its final push to the default branch was rejected.

`ant apply`, the `ant` CLI command that manages Claude API resources from files, remembers resource IDs in the lockfile `claude-lock.json`. When a run's lockfile never reaches the default branch, the next run does one of two things. It creates the new resources again, scheduled deployments included, or, if the earlier run also updated a resource, it refuses to apply.

On GitHub this happens when rules block direct pushes to that branch. To let the workflow push:

1. Add a GitHub App to the ruleset's bypass list.
2. Set `token` in the workflow's `actions/checkout` step to that app's installation token.

The lockfile commit can then land, and later runs update the resources already created.